**`VIDEO_SDK_TOKEN_ENDPOINT`: that's something I define on my own backend, not a value I copy out of Zoom Marketplace, right?**

Right. According to the Video SDK iOS reference in the partner-built Zoom plugin (Anthropic's knowledge-work-plugins repository), the place to find `VIDEO_SDK_TOKEN_ENDPOINT` is "Your backend config". It names the token fetch endpoint, meaning the endpoint that the iOS app uses to get its Video SDK token, and it is a required variable. That sets it apart from the other two required variables, `ZOOM_VIDEO_SDK_KEY` and `ZOOM_VIDEO_SDK_SECRET`, which the reference locates in Zoom Marketplace under the Video SDK app's App Credentials.